**Checking for a Claude Academy badge and parsing enrollment times**

Whether a member holds a course's badge shows in one nullable value: null means no badge, and a time like `2026-12-08T18:04:10Z` means it was issued then. That value is `badge_issued_at`. It uses the RFC 3339 format, as do an enrollment's `created_at` and `updated_at`, so one parser handles all three once null is accounted for. These fields come from List Academy Enrollments in the Claude API, called with a `read:academy` Admin API key. Claude Enterprise organizations can use it unless HIPAA readiness is enabled, and Claude Platform (Claude Console) organizations cannot.